Kenji's internal dashboard records many kinds of API responses in one activity log, and he wants each entry labeled by what happened. For removed skill revisions he has been guessing the label from the request URL, a method that broke when he rearranged his proxy paths.

The response body gives him a steadier signal. The Claude API's Delete Skill Version endpoint, `DELETE /v1/skills/{skill_id}/versions/{version}`, returns a `DeletedSkillVersion` object whose `type` field names the deleted object type. For Skill Versions, the value is always `"skill_version_deleted"`:

```json
{
  "id": "id",
  "skill_version_id": "skill_version_id",
  "type": "skill_version_deleted"
}
```

Kenji can compare `type` with that exact string and, on a match, label the entry as a deleted skill version. The `skill_version_id` field in the same object tells him which version it was.